**Q: I've run sales teams for years and care most about where prospects leak out of the pipeline. How does the growth-pulse skill score that?**

The growth-pulse skill in Anthropic's small-business plugin calls this stage drop-off: the share of what enters a funnel stage that the stage loses. Its default status is green when no single stage loses more than 50% of what enters it, yellow when one stage loses 50% to 70%, and red when one stage loses more than 70%. According to the skill's thresholds file, a red stage drop-off is "almost always the highest-value finding in the pulse," the pulse being the skill's report. Like the other cutoffs in that file, these are small-business defaults meant to be tuned to the owner's actual targets.